An old log at Yusuf's company mentions a Model Context Protocol (MCP) add-on nobody remembers. He wants to learn what it did and why it disappeared, and he fears the record was deleted.

He should look in the `specification/archived/` directory of the extension's `ext-<area>` repository, which holds extensions that were promoted to Core or have ended. Under SEP-3392, the MCP Extension Lifecycle created 2026-09-25, an archived extension keeps its name, identifier and history, so the identifier in his log still matches. A notice at the top says why it was archived.

The repository itself may still be active. The Core Maintainers archive a repository when every extension in it is archived. An `experimental-ext-<name>` repository works differently: everything in it is Experimental, it needs no stage directories, and the Core Maintainers archive it as a whole.